Pitches and explainers are a post-implementation pattern in Thariq Shihipar's field guide to Claude Fable 5, dated July 6, 2026. Shihipar, of Anthropic, calls getting buy-in and approvals one of the most important parts of shipping something, and recommends building these artifacts into the final document. He gives two benefits. Understanding comes faster when reviewers begin with the same unknowns (gaps in knowledge about the work) that the author had. Approvals come faster when experts want to see that the unknowns and common failure points they would have anticipated were accounted for.